**I have an MCP server that speaks SSE and expects a custom header on requests. When did Claude Code start handling that combination?**

The two pieces arrived separately. Claude Code 0.2.54, released on April 2, 2025, added support for the SSE (server-sent events) transport of MCP, the Model Context Protocol. Custom headers came later: version 0.2.106, released on May 9, 2025, let MCP SSE server configs specify them.

For your server, 0.2.106 is the release that matters, since it was the first to pair the SSE transport with headers set in the server's config. Running `claude --version` shows which version you have installed.